A finance manager at a small publisher, Rashid, glances at the settings returned for a daily agent job and sees the figure 2500 next to USD. He asks the developer why each run may spend two and a half thousand dollars.

The ceiling is $25. In Claude Managed Agents (beta), a deployment's `budget` is a spend ceiling stamped onto each session created from that deployment. The Create Deployment response (`POST /v1/deployments`) reports it in this shape:

```json
"budget": {
  "type": "limit",
  "max_list_cost": {
    "amount": "2500",
    "currency": "USD"
  }
}
```

The `amount` is a string, and it counts cents: `"2500"` is $25 and `"500"` is $5. A report for Rashid should parse the string and divide by 100 before showing dollars. When no budget is set on the deployment, the `budget` field is absent from the response.